**Q: If one long answer takes several calls to finish, I'm only charged once, right? It's logically a single turn.**

Billing follows requests, not the logical turn. With Resumable Messages, the Claude API beta feature that continues a paused turn in further requests, the API bills each request of the turn that it serves. Retries are included.

Suppose your turn consists of a first request, two resuming requests, and one retry of a resuming request, and the API serves all of them. You are billed for four requests. To learn what the turn cost, add up `usage` across those requests. Anthropic's model pricing lists each model's rates, and cloud platform pricing covers access through a cloud platform.